**Custom tool results over an unreliable connection**

A custom tool in Claude Managed Agents (beta header `managed-agents-2026-04-01`) runs in the client's code. In a session with async tools, where the agent continues working during calls, the normal path is short. An `agent.custom_tool_use` event arrives; if the call is allowed, the client starts the tool and keeps reading the stream; when the tool finishes, the client sends `user.custom_tool_result`. Three things can interrupt that path, and each has its own remedy.

The first is a failed send. A network error, a 429 or a 5xx status calls for sending the same result again. The call stays open until a result reaches it, and a duplicate changes nothing about the call.

The second is a lost stream. Connections drop, and the server itself can end a stream, reporting no error, once several minutes pass with no event. The client prepares with two writes to storage that survives the client: the call's ID before the tool starts, and the result before it is sent. After reconnecting to the session, the first record shows which calls were already started, and the second supplies results to send.

The third comes from the server, which can close a call that is still executing, as happens at an interrupt. Any result that the client sends for it is ignored. Closing the call doesn't halt the client's code, so a long invoice import would continue unless the client notices the server's error result and acts on it. A self-hosted worker can likewise still run a call that has been closed.